**Q: My agent does great work all afternoon, then I start a new session and it knows nothing about it. How do people get around that with Claude?**

They use memory, also called structured note-taking. The agent regularly writes notes that are persisted outside the context window and pulls them back in later. With minimal overhead, this preserves progress and critical context that would otherwise be lost across dozens of tool calls or across a context reset. A reset can be a new session, as in your case, or the point after compaction has replaced the conversation with a summary. Either way, the agent reads its own notes and continues. The Claude API offers this as the memory tool, `memory_20250818`, with storage that you implement.